**I've worked with HTTP and DNS caching for years. Can I assume MCP's cache TTL is in seconds like `max-age`?**

That assumption would be off by a factor of 1,000. The `ttlMs` field from Model Context Protocol proposal SEP-2549 (created 2026-04-09), which says how long a result such as `resources/list` stays fresh, is in integer milliseconds. The proposal itself notes the contrast with familiar systems: HTTP `Cache-Control: max-age`, DNS TTL and GraphQL's `@cacheControl` `maxAge` all use integer seconds. The system it matches is gRPC, whose `grpc-retry-pushback-ms` is a server-provided retry hint in milliseconds, a different use case with a similar pattern. In MCP, five minutes is `300000`. Since the SEP records the design as accepted, check the current specification for later changes.